Exploring many versions of a generative artwork does not require a separate file for each version. Previous, next and random buttons step through seeds, the numbers that drive the artwork's seeded randomness, and every variation appears inside the same HTML file. Anthropic's algorithmic-art skill, found in the anthropics/skills GitHub repository, calls this feature seed navigation and includes it by default in the p5.js artifacts that Claude builds.